Wanting the best possible captions, the developer of a photo-book printing service is about to hardcode Claude's top setting on every request. The reasoning is that higher must be safer.

The setting is effort, which controls how many tokens Claude spends on a response through the Claude API, and its top level is `max`. That level costs much more. In Anthropic's example sweep on Claude Opus 5.5, `max` used about 5–10 times the output tokens of `xhigh`, the level just below it. The ratio came from one sample prompt and will differ for other prompts and models.

`max` belongs only where a gain has been measured. The developer should send real caption requests with `output_config={"effort": "max"}` and with lower levels, compare tokens and time, and read the captions. Routes where `max` shows no improvement can stay lower. Only certain Claude models support `max` and `xhigh`.